**A model's name and a model's lifespan: the case of Claude Sonnet 5.5**

Every request to a Claude model depends on two things that are easy to blur together. One is the string that identifies the model, its model ID. The other is how long that model will remain available. Claude Platform treats these as separate subjects and gives each its own page.

Naming belongs to "Model IDs and versioning", at https://platform.claude.com/docs/en/about-claude/models/model-ids-and-versions. That single page explains three things: model IDs, aliases and pinned snapshots. Claude Sonnet 5.5 shows why naming deserves attention, since its ID is `claude-sonnet-5-5` on the Claude API, `anthropic.claude-sonnet-5-5` on Amazon Bedrock, and `global.anthropic.claude-sonnet-5-5` on Amazon Bedrock (bedrock-runtime).

Lifespan belongs to "Model deprecations", at https://platform.claude.com/docs/en/about-claude/model-deprecations. It publishes each model's lifecycle status along with its retirement commitment. Claude Sonnet 5.5 was released on September 28, 2026. Its status is Active (legacy): the model is still available, but Claude Sonnet 5.6 is the current Sonnet model and developers should consider migrating to it. Its retirement is set for not sooner than September 28, 2027, which marks an earliest date and not a scheduled one.

The deprecations page spans every Claude model, not only the Sonnet family. A product that sends some traffic to Claude Sonnet 5.5 and some to Claude Haiku 5.5 can check the status of both in the same place.

The wording of a question usually shows which page answers it. "How does a pinned snapshot work?" and "What is an alias?" are versioning questions. "What stage of its lifecycle is this model in?" and "What has been committed about its retirement?" are deprecation questions.